Dana runs a small catering business and suspects she has been asking Claude for help with menus far more than with the invoices she meant to sort out. She has been scrolling through old chats and keeping a tally on paper to find out.

The monthly recap in Claude covers this question. It shows a person how they have been using Claude: the topics they spent time on, when they tend to reach for it, and where they might try something new. The recap is designed to reflect those patterns back without judgment, so Dana decides what, if anything, she would like to change. It is available on Free, Pro, Max, and Ultra plans, not on Team or Enterprise plans, and it appears only when memory is turned on. On the web, Dana goes to Settings > Wellbeing and selects "View" under Reflect.